**Q: Mixed fleet: Macs on Jamf, Windows PCs on Intune. Which files do I export for Claude Desktop on 3P?**

Export one file per platform from the **Export** menu of Claude Desktop's in-app configuration window for third-party (3P) inference:

- **Macs:** the `.mobileconfig` profile, which works with Jamf or any macOS MDM (mobile device management) tool.
- **Windows PCs:** the `.reg` policy file, which works with Intune, Group Policy, or any Windows MDM.

Author the configuration on a device where the window is editable. If a managed profile on the device sets any key other than app-behavior keys, the window opens in read-only mode and shows the deployed values.